Keeping legacy source read-only during a run of the Code Modernization plugin depends on the workspace's permission rules, specifically on denying `Edit(/legacy/**)`, as described under "Set it up so it runs smoothly" in the plugin README. That protection does not come from the live progress pane. The pane, an early-access feature, is an observer that lets every edit and command through without stopping or altering it.